OAuth token exchange, token storage, REST API calls and business logic all belong on the server side of a Zoom App, a web application that runs in the Zoom client's embedded browser. When the frontend needs that server, it makes a normal request such as `fetch('/api/data')`. The component that answers is the app's backend. The Zoom Apps architecture diagram in the partner-built Zoom plugin, kept in Anthropic's knowledge-work-plugins GitHub repository, depicts that backend as an Express/Node.js server.